Hoping to stop re-uploading long chats, a developer on a fantasy-football advice app searches Claude Platform for a separate URL where conversations are registered and fetched.

No such URL is involved. The fitting feature, message threads (beta), works through the Messages API that the app already calls for `claude-sonnet-5`. The applicable endpoint is `/v1/messages` with the `thread` parameter, sent with the beta header `message-threads-2026-08-12`. The response is the usual message.

The opening request to `/v1/messages` includes:

```json
"thread": {"type": "create"}
```

The API stores the conversation, including Claude's reply, under the response `id`. Follow-up requests go to `/v1/messages` again with `"type": "continue"` and that `id` as `previous_message_id`.

There is no API to list, read, or delete a thread. Other APIs do not accept `thread` either: token counting returns a 400 error, and a Message Batches item ends with an `invalid_request_error`.